**Predictable SDK apps regardless of local configuration**

An application should behave the same way whatever configuration happens to sit on the local filesystem. With that aim, the TypeScript Claude Agent SDK in release 0.1.0 ended automatic loading of `CLAUDE.md` and `settings.json` files, subagents and slash commands. Production deployments, test runs and CI/CD pipelines became better isolated as a result. Developers who still wanted filesystem settings named the locations to load, chosen from `["user", "project", "local"]`, in a new option called `settingSources`.